**Q:** Need sample button and sign-off wording per channel. Does Anthropic's marketing plugin include any?

**A:** Sample calls to action, sorted by context, are in the plugin's `content-creation` skill in the knowledge-work-plugins repository:

- Blog post: "Read our complete guide to [topic]" or "Subscribe for weekly insights"
- Landing page: "Start free trial", "Get a demo" or "See pricing"
- Email: "Read the full story", "Claim your spot" or "Reply and tell us"
- Social media: "Drop a comment if you agree", "Save this for later" or "Link in bio"
- Case study: "See how [product] can work for your team" or "Talk to our team"

Bracketed words are placeholders for your own topic or product.